**Turn cards and `{role, content}` lists**

Turn cards are how the full viewer, `build-report.mjs`, displays a conversation in the claude-api skill's `/claude-api hillclimb` report. The per-round trace check opens one transcript and confirms it renders as distinct cards, not as a single text blob. With the lite report, the check moves to a linked trace file, which should be a JSON list of `{role, content}` turns:

```json
[
  {"role": "user", "content": "..."},
  {"role": "assistant", "content": "..."}
]
```